**Can someone with read access export your Claude doc?**

For most docs, yes. A person you've shared a Claude doc with can usually export it as PDF, Word, HTML, Markdown or plain text, even if they were invited from outside your organization and can't comment or edit. The access level that allows this is Viewer, which covers opening an artifact and reading the comments on it. Downloading files that an artifact offers is also possible at this level on most artifacts, for people in your organization.